Diego, a junior developer, once got an error when he tried to send someone a link to a Claude Code session. Since then he has reasoned that the system screens everything, so any session that goes through without complaint must be fine to pass around.

The server does block sharing of Claude Code cloud and Remote Control sessions in some cases, with a message such as "This session can't be shared." Being allowed to share is not a clean bill of health, though. A session the server lets through can still contain sensitive content, for example a token in command output or an email returned by a connector.

Diego still needs to read the session himself in the **Verbose** view, which expands tool calls, before sharing. If it holds something recipients shouldn't see, its visibility should remain **Private**.